The Tabs MCP connector, according to its listing in the Claude marketplace, needs no custom integration code. Users connect their AI tools to Tabs through the connector, which uses the Model Context Protocol (MCP), and then ask questions in natural language about their billing, revenue and contract data.